**Q: I set `logLevel: "off"` and plugged in my own logger, yet the Anthropic TypeScript SDK still prints a deprecation warning to the console. Shouldn't "off" silence it?**

Not for deprecation warnings. They can appear at any log level in the Anthropic TypeScript SDK, including `'off'`, so this client can still print them:

```typescript
const client = new Anthropic({
  logLevel: "off"
});
```

Your custom logger doesn't capture the warnings about a deprecated model or a deprecated `thinking` setting either. The SDK emits those with `console.warn`, even when you have set the `logger` option. That explains why the message goes to the console instead of through your logger. Check the warning's text to see whether it concerns the model or the `thinking` setting in your request.